**My Claude Tag Terraform run stops right at the provider. I grabbed an admin key from a different org of ours. Is that why?**

That would do it. The Anthropic Terraform provider has an organization pin, which stops the provider when the API key belongs to an organization other than the one you configured. For Claude Tag (a beta API, limited to Claude Enterprise organizations), two values must match:

- `organization_id` in the provider block holds your Claude Enterprise organization's ID.
- The key is an Enterprise Admin API key for that same organization.

To check the ID, make that organization the active one in claude.ai and open **Settings > Account**, where it appears as **Organization ID**. Then use an Enterprise Admin API key that belongs to it.